Three per-level documents, each mixing teacher notes with student content, are named as a specific failure mode that Claude must never produce when differentiating a social studies lesson. The required deliverable instead separates audiences: one cohesive plan for the teacher spanning every level, plus 3 student-only worksheets. That requirement is R1, one of the eight differentiation rules in `references/social_studies.md` of the `k12-lesson-differentiation` skill.